**Catching MCP server risks before they reach the main codebase**

To spot potential risks from a new Model Context Protocol (MCP) server while the main codebase is still untouched, a team can run the server in isolation first. Three things are watched there ahead of production deployment: the server's security behavior, its API calls and the flow of data. This recommendation for teams using Claude Code comes from Anthropic's guide "Scaling agentic coding across your organization", where it is called integration sandboxing.